Writing `assetClassId` rather than `asset_class_id` is a requirement when managing cost basis in TRES Finance from Claude Code. The camelCase rule covers all variable keys as well as nested input fields. These calls are sent to the MCP server named `user-tres-finance`, which is the TRES Finance MCP connector. Both the connector requirement and the naming rule are stated in tres-cost-basis, the cost basis skill of the TRES Finance plugin.